**Response got cut off partway by a safety block. What do I pay for?**

You pay for the input and the partial output. When a request to Claude Opus 5.6, Opus 5.5, or Opus 5 is blocked midstream, after Claude has begun responding, both the input tokens and the tokens streamed before the block are charged. The rates are those of the model that produced them. If Claude Opus 5.5 had streamed part of an answer before the block, for instance, the input and those streamed tokens are billed at Opus 5.5 rates. Any fallback response that another model then gives through automatic model switching is a separate charge.